The testing order of the measured search, which evaluates many latency changes for a Claude API workload, has four steps. Caching is measured first. Next comes a joint sweep of model x effort x thinking, where each mix of the three is a configuration. After the sweep, every remaining change is measured once. Last, combinations of those changes (sets switched on together) are tried on the best configurations.